A wedding-photography studio wants clients' shot lists uploaded for its album-layout agent, but file uploads don't work on its freshly installed self-hosted Claude Managed Agents server.

The Files API is off until the server is told where to keep file contents. That choice is `files.store.backend` (`CMA_FILES__STORE__BACKEND`), which has no default. It accepts four values:

- `azure`, `gcs`, and `s3` are cloud stores, and each needs `store.backend: postgres`.
- `directory` is for servers on one host.

The studio runs everything on a single machine, so it sets `files.store.backend: directory`, points `files.store.directory.path` at an existing directory, and restarts the server. If it later spreads across several hosts, it would pick one of the three cloud values and would need `store.backend: postgres`.